For a team that reaches Claude through Amazon Bedrock, the Anthropic CLI (`ant`) picks that platform when it is given a Bedrock region. Version 2.15.0 or later is required, and an earlier match in the credential order, such as an exported `ANTHROPIC_API_KEY`, takes priority. The region is supplied in the `ANTHROPIC_BEDROCK_REGION` environment variable or with the `--bedrock-region` flag.